How often does the fallback lose reasoning? The developer of a newsroom fact-checking assistant can't tell. Her client retries on Claude Fable 5.1 when a Claude Fable 5.2 call goes wrong, and those retries come back as ordinary successes. She has been guessing from response times.

Claude Platform can report the loss directly. When a conversation moves from Claude Fable 5.2 to a model that can't read its thinking blocks, such as Claude Fable 5.1, the API drops those blocks and the request still succeeds. A beta header makes the drops visible:

```text
anthropic-beta: thinking-binding-controls-2026-08-01
```

With that header, the response field `input_transformations` lists each dropped block with `reason: "model_binding_mismatch"`. She can log those entries and count them per conversation. The dropped input tokens aren't billed, though cost and latency can rise on the first turn after the switch.